A karaoke app streams Claude's song suggestions onto the screen as they are written. Its developer built the parser by printing raw output from a few test calls and handling whatever appeared, so anything he has not seen yet falls into a branch marked "unknown."

The Claude API's Create a Message reference removes the guesswork: `https://platform.claude.com/docs/en/api/messages/create.md`. It is the place to look up a response's fields, its stop reasons (the values that say why a response ended) and the streaming event types. The `usage` object, including cache and thinking token counts, is described there too.

He lines up his parser's branches against the documented event types, adds the missing ones, and decides what the app shows for each stop reason. For SDK examples and best practices on streaming, he reads `https://platform.claude.com/docs/en/build-with-claude/streaming.md`.